`request completed` with status 301, 302, 307, or 308 in the proxy log of a Claude Enterprise MCP tunnel shows that the MCP server answered with a redirect. The proxy returns the server's response unchanged, redirect included. Edit the connector URL so that it contains the final path, along with any trailing slash. If the server redirects `/mcp` to `/mcp/`, for example, the connector URL should end in `/mcp/`.